"Reversal of Polarity" and "Comparison Shopping" are the first two key principles of the Intuition Pumps skill in Anthropic's bio-research plugin. Reversal of Polarity says to treat research ideas with skepticism, not reverence, and to look for flaws before falling in love with an idea. Comparison Shopping says to develop multiple ideas in parallel, on the grounds that the act of comparison improves decision-making.